**Q: Storing an MCP token in an existing Managed Agents vault, Java. Does the vault ID go in the builder or as an argument?**

For creation, it goes in as the first argument. A vault in Claude Managed Agents holds credentials for MCP servers, and you add one through `client.beta().vaults().credentials().create(...)`. The second argument is a `CredentialCreateParams`, which carries a display name and the `auth` details:

```java
var credential = client.beta().vaults().credentials().create(vault.id(),
    CredentialCreateParams.builder()
        .displayName("Alice's Slack")
        .auth(oauth) // a built BetaManagedAgentsMcpOAuthCreateParams
        .build());
```

Here `oauth` stands for the OAuth settings you built for the MCP server. Keep the returned `credential`, because rotating the tokens later takes `credential.id()`. This API is part of the Java SDK's beta namespace.